An account's title may differ from the names of the household it belongs to, as with a trust account. For that case, the instructions sent along with a read of custodian data, called the dispatch, state that such a title is not a mismatch and that the advisor has confirmed the accounts. The read itself covers the confirmed accounts, no more and no fewer. These requirements belong to `account-only-systems.md` in Anthropic's Claude for Financial Advisors plugin.